**Our key was added this morning, so is everything under it?**

A drone-mapping company has just supplied its own encryption key to Anthropic. A developer tells the team that all security sign-offs, including the notes she typed minutes later, are now under that key. She may be wrong twice.

The setting is customer-managed encryption keys (CMEK), and the sign-offs are attestations on the Security posture page in claude.ai. An attestation has fields (control, value, time, account) and a comment, the written answer saved with it. Under CMEK, only the comment is encrypted with the organization's key. The fields are stored without it.

Timing is the second catch. The key might not take effect as soon as it is set up, and a comment saved before it takes effect stays under Anthropic's key. To have new comments covered, she should save them after the key has taken effect.